**Q: We have no CLM and I can only dig up our templates and four signed deals. My understanding is the commercial-legal setup will accept that but mark the results somehow. Correct?**

That's right. For teams with poor contract visibility, such as scattered Drive folders and no CLM (contract lifecycle management system), the cold-start-interview skill in Anthropic's claude-for-legal commercial-legal plugin tells Claude to accept whatever they can pull together. It treats templates plus even 3-5 agreements as better than nothing.

The condition is that every section of the practice profile, the document describing your team's positions, gets this flag:

```
[LIMITED DATA — N agreements reviewed]
```

Teams with a CLM or good visibility should aim for 5-10 signed agreements, with 20 being better.